**Can my code assume the final block of a computer use batch is a screenshot?**

*I'm running `claude-opus-5-6` with `computer_toolset_20260801`, and I wrote my viewer to refresh from the last action's image.*

Don't hard-code that assumption. A batch action is a response in which Claude returns several computer use calls at once, such as `left_click`, `type` and `screenshot`. Claude Opus 5.6, like other models that support the toolset, typically finishes a batch with `screenshot` so that it can observe the outcome before determining what to do next. That is the usual pattern and not a guarantee, so some batches will end on another action. If you want a screenshot every time, prompt for it: tell Claude in the system prompt to end each group of actions with a screenshot.